`HandleWindowsMoveMsg()` in the Zoom Meeting SDK for Windows exists only on `ICustomizedShareRender`, the interface for screen share rendering, and not on `ICustomizedVideoContainer`:

```cpp
// On ICustomizedShareRender only
virtual SDKError HandleWindowsMoveMsg() = 0;
```

The Zoom plugin's Custom UI architecture page offers a hedged explanation for the gap. It says the video container likely handles window moves internally or uses the FLIP model, which doesn't have the stale composition issue that this method corrects.